April 22, 2026 was the compliance deadline for the 2025 Amendments to COPPA (16 CFR Part 312), the children's online privacy rule. Knowing only the rule as it stood before 2025 lets a plugin appear competent while actually being out of date, so the FTC's COPPA page is the place to confirm where things stand. Both the date and the warning come from the Privacy Currency Watch, a reference file in the privacy-legal plugin of Anthropic's claude-for-legal repository that was verified in May 2026.